**`localhost` versus `127.0.0.1` in OAuth registrations**

Both `localhost` and `127.0.0.1` lead to one listener on port 6276, which makes them look interchangeable. To an authorization server they are not: a registration for `http://localhost:6276/...` is no match for a request using `http://127.0.0.1:6276/...`. Exact agreement with the registered value is required of every redirect URI the MCP Inspector uses, including its CLI and TUI default, `http://127.0.0.1:6276/oauth/callback`.